A history teacher who works with Claude in claude.ai has put together a folder on her laptop. It holds her instructions for building lesson plans and a reference file of the worksheet layouts she prefers. She wants Claude to be able to use it.

Her folder is a custom Agent Skill, a set of instructions, scripts and resources organized around a SKILL.md file that an agent loads on demand. A skill has to be installed where the agent can find it, and the method depends on the product. In claude.ai, a custom skill is installed by uploading it as a zip file.

She compresses the folder, including SKILL.md and the reference file that its instructions point to, and uploads the zip in claude.ai. Anthropic's guide on how to create custom skills in claude.ai covers this route. Her next step is to test the skill on a real lesson plan.